**Uploading without a file on disk (Anthropic Java SDK)**

An application that generates text at runtime, or reads a document from a URL, can upload it to the Claude API straight from an `InputStream`. Generated bytes are wrapped in a `ByteArrayInputStream`; a remote PDF is opened with `URI.create("https://example.com/path/to/file").toURL().openStream()` and paired with a name such as `document.pdf` and the type `application/pdf`. In both cases the stream, a filename and a content type are given to `MultipartField.<InputStream>builder()`.

```java
FileUploadParams params = FileUploadParams.builder()
    .file(
        MultipartField.<InputStream>builder()
            .value(new ByteArrayInputStream("meeting notes".getBytes()))
            .filename("notes.txt")
            .contentType("text/plain")
            .build()
    )
    .build();

FileMetadata fileMetadata = client.files().upload(params);
```